**C# dev, reading Python samples. What goes inside the schedule for a Claude Managed Agents deployment, and are the names the same for me?**

The `schedule` object of a scheduled deployment (a beta feature that starts agent sessions on a recurring timetable) carries three values: a `type` of `"cron"`, a cron `expression` and a `timezone`. This one fires on Fridays at 8:00 PM New York time:

```json
{"type": "cron", "expression": "0 20 * * 5", "timezone": "America/New_York"}
```

The C# SDK capitalizes the names as `Schedule`, `Expression` and `Timezone`, and the Go SDK spells them the same way. Whichever language you use, one minute is the finest granularity supported, so a schedule cannot be set in seconds.